Is the problem temporary, or does the parent organization lack local sessions altogether? A client of the Claude Enterprise Compliance API can tell from the response to any call under `/v1/compliance/apps/sessions/local`, whether it lists sessions, retrieves one session's metadata, or reads its messages. Listings or captured content that are briefly out of reach produce a 503. An organization to which these sessions on users' machines are not available at all gets a 404 whose message reads `Local sessions are not available.`